`max` effort has the same purpose on Claude Sonnet 5 and Claude Sonnet 4.6: tasks that require the absolute highest capability, with no constraints on token spending. It is a value of the effort parameter, which sets how many tokens Claude uses and is sent as `output_config.effort` in the Messages API. Claude Sonnet 5 also offers `xhigh`, which is aimed at the hardest coding and agentic tasks.